On a ski resort's operations backlog are two tickets. The first asks that Claude be able to post to the lift-status service it already reads. The second asks that a webcam host Claude may currently call be refused from now on.

Both hosts are named in Claude Tag domain entries, which allow or block Claude's requests. The first ticket is the ordinary use of an update in the Claude Tag API, a beta for Claude Enterprise organizations only: the entry should match different requests. In the Python SDK:

```python
client = anthropic.Anthropic()

domain = client.beta.organization.claude_tag.bundles.domains.update(
    "apr_01Tk7mWb4XcQ9dF2yLs8Vn3e",
    bundle_id="capp_011CZkZjLP1cWxj5EtMmdgbq",
    match={"methods": ["GET", "HEAD", "OPTIONS", "POST"]},
)
```

The methods list replaces the stored one, so it repeats the existing three. The second ticket is different. Switching an entry from allow to block, or from block to allow, requires more fields than this kind of update sends.